**Q: I run a small repair shop and help coordinate volunteers for a local club on weekends. I assumed the Fibery plugin for Claude was only meant for corporate things like sales and goal tracking. Is that right?**

A: No, its stated range is wider than that. The Fibery plugin's listing in the Claude marketplace says it covers processes "from sales and OKRs to repair orders, production queues and volunteer programs." Sales and OKRs (objectives and key results) are there, but repair orders and volunteer programs are named too, which matches both of your cases. The listing also addresses a "company, team, shop or club." You describe how yours works, and the plugin gets it running in Fibery.